**Reading the system text a deployment appends**

System content that a deployment appends through its initial events, the events sent to a session just after it is created, can only be text. Reaching the actual words with the Anthropic Terraform provider means going through `text` twice: the block's `text` attribute, then the nested `text` string within it. These blocks are listed, read-only, in `content` under `items.initial_events.system_message` of the `anthropic_beta_deployments` data source.

```text
system_message
  content        # system content blocks to append, text-only
    text
      text       # the text content
```